The monthly count of new plugins at an agricultural co-op looks too low. Everything the agronomy team maintains in Git is missing from it.

The report counts `claude_plugin_created` events from the Compliance API Activity Feed of the co-op's Claude Enterprise organization. That event fires for a plugin created by an upload, whether through the Plugins API or in claude.ai, or by an accepted request to publish. A plugin that arrives by Git synchronization does not produce it and emits only `claude_plugin_version_created`.

`claude_plugin_version_created` fires whenever a version is stored. For versions stored by a Git synchronization, the event is attributed to a `system_actor`, whereas writes through the Plugins API carry an `api_actor`. To include the agronomy plugins, the report also has to read version events and note plugin IDs it has not seen before.